Noor, a security researcher, told Claude Code that she wants to be asked before it changes models over a flagged message. During a long task, one of the helper agents that Claude Code started came to a halt, and she wants to know whether something broke.

The behavior may come from a change in Claude Code 2.1.318. These helpers are called subagents, and the setting involved is "Switch models when a message is flagged". When that setting is "Ask each time", subagents now stop instead of switching models. With Noor's choice in place, a subagent that would have moved to another model over a flagged message stops. The change is tied to that one value, "Ask each time".